Tomás manages IT at a logistics company, and the operations director wants Claude's multi-step work tool on every laptop by Friday. His SSO group mappings are only half tested, custom roles are still drafts, and nobody has tried the Slack connection.

The product is Claude Cowork, where users delegate multi-step tasks to Claude and get finished deliverables back. In an enterprise rollout, deployment comes last in the technical setup: Claude Cowork is deployed only after identity, access controls, and connectors are all confirmed working.

For Tomás the order is fixed. He finishes SSO and SCIM with the IdP groups that later steps reference, then configures role-based access controls, then enables connectors such as Slack, Google Workspace, or M365 so that access rules exist before those connectors go live. Once each layer is confirmed working, he deploys the Claude Desktop app.